Render's official MCP server, the connector through which AI apps and agents manage Render infrastructure in natural language, has a stated design goal concerning secrets. According to its Claude marketplace listing, the server is designed to keep secrets out of the AI app's context. Connection strings are the example of such a secret that the listing gives.